`/dialer/call-lists` is the Zoom Auto Dialer API path for listing and creating call lists. The Auto Dialer reference in the Zoom plugin for Claude shows two methods on it:

```
GET  /dialer/call-lists
POST /dialer/call-lists
```

GET lists call lists and has the operation ID `ListCallLists`. POST creates a call list and has the operation ID `CreateCallList`. Both belong to the Call List Management tag.